The consequential-action gate in the ip-legal portfolio skill, from Anthropic's claude-for-legal repository, is a confirmation step shown to non-lawyers before a maintenance filing or fee payment is recorded. The skill tells Claude not to set a deadline's `status` to `filed` past this gate without an explicit yes. Three activities fall outside it and need no such confirmation: refreshing statuses, generating reports and surfacing upcoming deadlines.